A ferry operator's timetable assistant has one service in Python and another in C#. The developer wrote a loader that parses a settings file and hands the key and address to each client, and she wants to delete it.

For API key authentication on Claude in Microsoft Foundry, the Anthropic SDK's Foundry client requires an API key and either a resource name or a base URL. It reads these automatically from environment variables, if they are defined:

* `ANTHROPIC_FOUNDRY_API_KEY`: the API key
* `ANTHROPIC_FOUNDRY_RESOURCE`: the Foundry resource name, such as `example-resource`
* `ANTHROPIC_FOUNDRY_BASE_URL`: the full base URL, such as `https://example-resource.services.ai.azure.com/anthropic/`

The base URL variable is an alternative to the resource name in every SDK except C#. For her two services, setting the key and `ANTHROPIC_FOUNDRY_RESOURCE` covers both languages.